A product manager for a career coaching platform has two notes from the week. A designer wants the invite link out of sight in the embedded Zoom meeting, and a coach reports that showing slides to a client keeps going wrong. She has to categorize both for engineering.

The Meeting SDK triage intake in the Zoom plugin, a partner-built Claude plugin in the anthropics/knowledge-work-plugins repository, has a symptom bucket for each. UI/customization issues include "hide meeting info", "hide passcode/invite URL" and "remove buttons". Media issues include "no audio/video", "screen share problems" and "performance/cpu".

The designer's request matches "hide passcode/invite URL" and goes under UI/customization. The coach's report matches "screen share problems" and goes under media. The intake's other two buckets for Zoom Meeting SDK symptoms are signature/auth and web environment.